**Connectors in Claude Cowork**

Connectors let Claude Cowork work directly with a user's systems, which makes Cowork more powerful. They are set up in Cowork by navigating to Customize → Connectors. The user controls permissions and access. Connecting tools is one of the setup steps in the "Open a new role" HR use case, along with adding a plugin and choosing a working folder.